**`WorktreeRemove` when an SSH session is deleted**

`WorktreeRemove` is a hook on an SSH host, the counterpart of the `WorktreeCreate` hook that makes folders there. On third-party (3P) installs without the Admin Console, Claude Desktop v19.28495.1 (2026-12-15) changed deleting an SSH session: after the person confirms, `WorktreeRemove` runs on the folders that `WorktreeCreate` made. It can delete uncommitted work in those folders and the files of a disk mounted there. Administrators were told to check what their hook does before computers update.